An administrator who wants to see how skills are used across a Claude Enterprise organization can pull per-skill metrics from the Claude API. The results are ordered by skill name and are read page by page through cursor-based pagination. Two conditions apply: the organization is on a Claude Enterprise plan, and the request uses an API key with the `read:analytics` scope. The beta endpoint that serves this data is Get Skill Usage, at `GET /v1/organizations/analytics/skills`.